**Q: In the Chat SDK × Claude Managed Agents quickstart, `/api/history` gives me a 404 for a session I can see in the Console. I assume anything visible in the Console should load?**

That assumption is mistaken. The route goes through `ownedSession`, the gate in `src/managed-agents.ts` that checks every conversation ID, and it rejects a session that belongs to a different agent than `CLAUDE_AGENT_ID` or that is archived. The sidebar lists only this agent's sessions for the same reason.

A related message is "This session has ended on the server". It means the session behind the conversation was archived, deleted or terminated, or `.env` now points at a different agent. Start a new chat; the old transcript is still in the Console.